**Operations runbook: prompt cache settings for a help desk with uneven traffic**

This runbook covers a support assistant on the Claude API running Claude Opus 5.6, where all conversations share one cached system prompt. The setting under review is the cache entry's TTL (time to live), either 5 minutes or 1 hour.

**Step 1: measure the right interval.** Log the start time of every request that shares the prefix, then compute the gap from one start to the next. That gap decides the TTL.

**Step 2: classify each traffic period.**

- *Weekday business hours, a request every minute or so.* Gaps under 5 minutes call for the 5-minute TTL. Reading an entry restarts its timer at no extra charge (true of both TTLs), so this traffic keeps the entry warm for as long as it continues.
- *Evenings, a request every 15 to 40 minutes.* Gaps of 5-60 minutes call for `"cache_control": {"type": "ephemeral", "ttl": "1h"}`. Claude Fable 5.2, Claude Fable 5.1 and the Mythos counterparts are the exception, where a `max_tokens: 0` keep-alive on the 5-minute TTL usually costs less.
- *Overnight, several hours of silence.* Past one hour, neither TTL reaches the next request. Choose between re-warming the cache on a schedule (pre-warming) and accepting a cold miss on the first request that arrives.

**Step 3: include throughput in the decision.** On the Claude API, tokens read from the cache do not count toward input-token rate limits on most models; Haiku 3.5 is the documented exception. An entry that survives a quiet stretch therefore saves money and can also leave more of the rate limit available when traffic picks up again.